Each evening a climbing gym's developer compares two folder listings by script, guessing which route notes her route-setting agent would have wiped permanently. She wants evidence before she lets removals happen unattended.

The worker for self-hosted Claude Managed Agents (beta) can do this rehearsal itself. On the Python SDK's `EnvironmentWorker`, pass `memory_sync_deletions="log_only"`. The worker applies the checks of the default `"enabled"` mode, then logs the memories it would have deleted and leaves them in the memory store. Reading that log shows whether automatic deletion deserves trust.

If the gym decides that no route note should ever be removed by a worker, `memory_sync_deletions="disabled"` guarantees it. Neither value changes uploads or downloads. The `ant` CLI worker cannot take either value, because it always runs with the defaults.